**Q: Which endpoint gives an org-wide activity overview for a span of dates in Claude's organization analytics?**

Use Get Activity Summaries, part of the Claude platform's beta organization Analytics API:

```
GET /v1/organizations/analytics/summaries
```

It returns organization-wide activity summaries for a date range. That scope sets it apart from endpoints such as `GET /v1/organizations/analytics/users` or `GET /v1/organizations/analytics/skills`, which report per-user or per-skill data for a given day. Each per-day entry in the `/summaries` response is described by the `BetaAnalyticsSingleDayActivitySummary` object, so the range you ask about comes back as daily entries covering the whole organization.